**Why a subagent's version moved after you edited the list in Terraform**

Suppose a subagent ignores several new versions of its agent, then jumps to the newest one after you insert a different entry higher in the list. The Anthropic Terraform provider behaves this way for a `predefined_agents` entry that omits `version`. Such an entry resolves to the latest version at its first apply and again each time it shifts position. A new agent version alone leaves it where it is. The same holds under `subagents.enabled` and `workflows.enabled`.

```hcl
predefined_agents = [
  { agent = { id = anthropic_beta_agent.reporter.id } },   # newly added above
  { agent = { id = anthropic_beta_agent.researcher.id } }, # shifted, so it gets the latest version
]
```